Terraform stops partway for an aquarium-supply shop's engineer, with an error that matches nothing he has seen. His instinct is to copy the file to a clean directory and tweak a few inputs.

That is not the default fix. He is building a Google Cloud Storage bucket for customer-owned storage, the part of Enterprise Frontier Safeguards (beta) on Claude Platform that keeps Sealed Safety Data in his own cloud account. Certain failures have their own remedies, such as a taken bucket name or a tainted grant. For any other failed apply or failed **Test setup** (the Claude Console's check of the bucket), he reruns `terraform apply` in the original folder with every value unchanged.

One case adds a pause: if the project is new and Google Cloud refuses a grant or the bucket, he waits 10 minutes before applying again.